**Today's Latest build of Claude Desktop is buggy for me. If I flip back to Stable it downgrades, right? Otherwise I'll just reinstall.**

It won't downgrade, and you shouldn't reinstall. Claude Desktop only moves to newer versions, so changing the release channel from Latest to Stable leaves your current version in place until a newer Stable version comes out. Until then you receive no Stable updates, including urgent fixes, which can contain security fixes. If a Latest update has already downloaded, it still installs when you restart.

Reinstalling to get back sooner can put data stored on your computer at risk, especially on Windows. Select "Stable" under Settings > Desktop app and wait for the newer Stable version.